Rewriting an authorization server's metadata for OAuth through a Claude Enterprise MCP tunnel changes several hostnames, but one value has to survive the edit. Below, Claude's URLs are on the tunnel hostname and the browser's URL is on the corporate host:

```json
{
  "issuer": "https://auth.abc123.tunnel.anthropic.com",
  "authorization_endpoint": "https://sso.example.corp/authorize",
  "token_endpoint": "https://auth.abc123.tunnel.anthropic.com/oauth/token",
  "registration_endpoint": "https://auth.abc123.tunnel.anthropic.com/oauth/register",
  "code_challenge_methods_supported": ["S256"]
}
```

The last entry is the one to preserve: in this method, called split metadata, `S256` stays listed in `code_challenge_methods_supported`.